**A usage dashboard that lost its desktop sessions**

Noor keeps an observability dashboard of Claude Code activity, fed by OpenTelemetry, the standard through which Claude Code exports telemetry. Her queries filter on the service name `claude-code`. After an update, the designers who work in the desktop app's Code tab disappear from the charts.

Their data arrives under another label. Claude Code 2.1.332 (November 25, 2026) changed the default OpenTelemetry `service.name` of desktop Code tab sessions to `claude-code-desktop`. Noor can respond in either of two ways. She can update the filters keyed on `claude-code` so that they also match `claude-code-desktop`, which lets her tell desktop sessions apart. Or she can set `OTEL_SERVICE_NAME` to keep the old name for those sessions, which leaves her queries untouched:

```bash
OTEL_SERVICE_NAME=claude-code
```